A revenue systems administrator is documenting what information about each employee an AI assistant receives when it looks up the signed-in person in Common Room. She wants a field-by-field list for her internal wiki.

The partner-built Common Room plugin's `Me` context guide gives that list. The `Me` object, which represents the authenticated user, returns a user profile with five parts:

- The login identifier, either an email or a username.
- The full name and display name.
- The job title and role.
- The Persona in Common Room, for example AE, SDR, CSM or Manager.
- All linked profiles, for example a Salesforce user ID or a LinkedIn handle.

The plugin has Claude draw on these fields in later work: name, title and role personalize outputs, and Persona shapes how they are framed.